Over a few months, Jonas has customized Claude Code heavily: two plugins, several MCP servers, and hooks for his formatting workflow. Lately its CPU and memory use is high, and he plans to spend the evening removing his additions one by one without knowing whether any of them is to blame.

One restart answers that question first:

```bash
claude --safe-mode
```

Starting Claude Code with the `--safe-mode` flag checks whether a plugin, MCP server, or hook is the source of the high CPU or memory usage. Jonas works in that session and watches resource use. If usage drops in safe mode, the next step is to debug his configuration to find which plugin, MCP server, or hook is responsible. The safe-mode restart points to the group of suspects, and the configuration debugging identifies the individual one.